A communications manager at a mid-sized firm discovers a social profile that uses her chief executive's name and photo but was never created by him. A week later a colleague finds a copy of the company's website at an unfamiliar address. She wants to know whether anyone builds software aimed at this kind of impersonation.

Outtake does. The company built a fleet of cyber agents that identify threat networks and dismantle them. The agents work across three kinds of abuse: fake executive profiles, cloned websites and fraudulent apps. The first two match what the manager has seen.

The reason for the fleet is given in the description of Outtake's webinar on claude.com: AI is making it cheaper and faster for bad actors to operate online, and Outtake built the agents in response, as a way to fight back.